A connected CRM may lack tools for attaching files or for creating contacts, and a prospect's intake in Anthropic's Claude for Financial Advisors plugin has to allow for both gaps. With no way to create a contact, Claude is told to state that in its summary to the advisor and hand the files back. With no way to attach, it proposes a note on the contact or opportunity that lists the three output files and their saved location, leaving out every line item from the internal Analyst Handoff. Both fallbacks come from Step 5 of the prospect-intake skill.